**The tagged layout for retrieved documents**

Retrieved product descriptions reach Claude as numbered, tagged items, not as loose text, in the Claude Cookbook's Python notebook on retrieval-augmented generation with Pinecone. According to that notebook, dated February 18, 2024 and built around claude-2.1, this layout is a search template Claude has been trained with. Two results, with placeholder text, look like this:

```
<search_results>
<item index="1">
<page_content>
(first product description)
</page_content>
</item>
<item index="2">
<page_content>
(second product description)
</page_content>
</item>
</search_results>
```

Numbering starts at 1, and a newline separates one item from the next. The function that builds this string from a list of descriptions is `format_results`.